Moving a working `curl` call to the Claude API from a developer's terminal into a CI job changes how it should authenticate. In the terminal, the call can rely on `ant auth login` credentials, with the `ant` CLI supplying an access token through `ant auth print-credentials --access-token`. The same holds for any other HTTP client run outside CI. Once the request runs inside the pipeline, the method to use is Workload Identity Federation.